The Terraform for a new storage bucket is already drafted. A developer at a toy company, approved by Anthropic through the vendor of its Claude-powered design review tool, intends to create the bucket and an encryption key, then register both in the Claude Console herself.

For Enterprise Frontier Safeguards (EFS, in beta) on requests sent through a vendor's product, that last step is the wrong one: cloud resources for these requests should not be added in the Claude Console. After accepting the terms in Anthropic's Verification Portal, she asks the vendor how to set up the bucket and key. The company holds both, while the vendor connects them and turns on EFS in its product, provided it supports EFS. Her team also reviews each Safety Case, and Enterprise Data Controls doesn't cover requests that go through a vendor.